**How long a federated access token lasts**

One hour, or 3600 seconds, is the default lifetime setting for access tokens minted by an Anthropic federation rule, and the allowed range runs from 60 to 86400 seconds. A cap of `max(60, min(this value, 2 × remaining assertion validity))` seconds applies, so with the default setting an assertion that has 600 seconds of validity left gives a cap of 1200 seconds. Dropping the setting from the configuration does not reset it, and the current value stays. It is the `token_lifetime_seconds` argument of `anthropic_federation_rule` in the Anthropic Terraform provider (public beta).

```terraform
token_lifetime_seconds = 3600
```